`versions.list`, reached in Ruby as `client.beta.agents.versions.list(agent.id)`, returns the versions of one Claude Managed Agents agent. Chaining `auto_paging_each` onto the result runs a block for all of them. Every item yielded to the block has a `version` number and an `updated_at` timestamp, and calling `.iso8601` on the timestamp formats it for printing.

```ruby
client.beta.agents.versions.list(agent.id).auto_paging_each do |version|
  puts "Version #{version.version}: #{version.updated_at.iso8601}"
end
```